**Keeping a Code-only deployment after December 17, 2026**

People limited to Code in Claude Desktop on 3P (third-party deployments) can find the Claude tab appearing after December 17, 2026, on releases later than 4.4212 and its hot fixes. Setting `desktopHome` to `off` prevents this. Those releases also treat a device profile as uninstalled when every setting in it is past its deprecation date. The cause is that they stop honoring the old "Allow Chat" boolean, introduced in 1.13576.0 to enable Chat for quick questions and drafting. Earlier releases still read that deprecated key, `chatTabEnabled`, whose replacement is `desktopHome`.